**Can an MCP Interest Group vote on a spec change and make it stick?**

Interest Groups do not make binding decisions. Under SEP-2149, the Final Model Context Protocol governance proposal created 2025-01-15, an Interest Group typically works by rough consensus, and its output is recommendations, problem statements and use cases. It primarily operates with three participation levels: Observers, Participants and Facilitators. Binding decisions such as spec changes are made by Working Groups.

One option exists for groups whose work warrants formal decision-making. An Interest Group may adopt the WG Member tier, the level for sustained contributors with demonstrated expertise, though it is not required to. A group that adopts this tier may then use the Working Group decision process for its internal decisions.